Where does the new value for `tunnel.connectTokenSecret` come from after a leak on a Helm-installed Claude Enterprise MCP tunnel with a self-stored token? `kubectl` prints it when the replacement Secret is created. Swap `mcp-tunnel` for your install's name if it differs:

```bash
(
  printf 'Connect token: '; read -rs TOKEN; echo
  [ -n "$TOKEN" ] && printf %s "$TOKEN" |
    kubectl -n mcp-tunnel create secret generic "tunnel-connect-$(date +%Y%m%d%H%M)" \
      --from-file=connect-token=/dev/stdin
)
```

The token arrives through standard input and is saved under the `connect-token` key. The printed name is `tunnel-connect-` plus the year, month, day, hour and minute.